Late on a Tuesday, Noor's cleanup job fails while trying to take a former intern out of a workspace. Her monitoring shows only "403", and she wants the alert to say something more specific than a status number.

Her job uses Delete Workspace Member, the beta organization endpoint of the Claude API at `DELETE /v1/organizations/workspaces/{workspace_id}/members/{user_id}`. This endpoint lists one specific error code, `sandbox_egress_restricted`, which comes with HTTP status 403. The code appears in the response body as the value of `error.details.error_code`, so Noor has to read the body and not just the status line.

She updates the job to extract `error.details.error_code` and include it in the alert. She also keeps a fallback branch for other failures, because this endpoint, like any method of the Claude API, can return the general HTTP errors too.